**I just installed Claude Desktop on a test machine for Claude for Government and it's asking me to sign in to claude.ai. Did I get the wrong installer?**

That screen isn't a sign of a problem. An unconfigured Claude Desktop shows the claude.ai sign-in screen when it opens. For a single-machine setup, install the app, launch it, and remain on that screen without signing in, since the next steps (turning on developer mode and entering the Claude for Government address) begin from there. If the test machine runs Windows, the installer has to be run as a local administrator because it registers a Windows system service.